**Seeing what a Python agent run costs**

Noor teaches an evening programming course and wants students to see, right in their console, roughly what each agent experiment spent.

With the Python Claude Agent SDK, the cost arrives on `ResultMessage`. Students import `query` and `ResultMessage` from `claude_agent_sdk`, loop with `async for` inside an async function, and print `total_cost_usd` on each result. This example runs in single message input mode:

```python
from claude_agent_sdk import query, ResultMessage
import asyncio


async def main():
    try:
        async for message in query(prompt="Summarize this project"):
            if isinstance(message, ResultMessage):
                print(f"Running total: ${message.total_cost_usd or 0}")
    except Exception as error:
        print(f"Session ended with an error: {error}")


asyncio.run(main())
```

The `or 0` handles the field's optional type, since it can be `None`. The try/except catches the exception that a single-shot `query()` raises after yielding an error result. If more than one line prints, each is a running total and the last nonzero value counts. Noor reminds the class that the figure is a client-side estimate.